A desktop help-desk app written in C# sends tickets to Claude (`Model.ClaudeOpus5_6`) for suggested replies. The call returns, but the developer holds a collection of objects where she expected a string for the reply box.

In the Anthropic C# SDK, the response from `client.Messages.Create` exposes `message.Content`, a collection of content blocks. To get the words out, each block offers `TryPickText`, which works as an `if` condition and hands back the text block through an `out` variable:

```csharp
foreach (var block in message.Content)
{
    if (block.TryPickText(out var textBlock))
    {
        Console.WriteLine(textBlock.Text);
    }
}
```

Here `message` is the awaited result of the Claude Messages API request. The body of the `if` runs only for text blocks, and `textBlock.Text` is Claude's wording. In her app, she swaps `Console.WriteLine` for the code that fills the reply box.